While auditing a shared Redis instance, an administrator named Goran finds keys ending in `__subkeys` and `__sessions` and needs to know what they hold. They belong to `RedisSessionStore`, the reference Redis adapter that saves transcripts for the Claude Agent SDK for TypeScript. It uses four kinds of key:

- `{prefix}:{projectKey}:{sessionId}` is a list of main transcript entries, each one JSON.
- `{prefix}:{projectKey}:{sessionId}:{subpath}` is a list of subagent transcript entries.
- `{prefix}:{projectKey}:{sessionId}:__subkeys` is a set of the subpaths under that session.
- `{prefix}:{projectKey}:__sessions` is a sorted set (zset) that maps each sessionId to its mtime, the modification time in milliseconds.

The last key therefore tells Goran which sessions a project has and when each changed. On Redis Cluster, keys sharing the `{projectKey}:{sessionId}` prefix should hash to the same slot, which means wrapping them in `{...}` hash tags. The adapter is reference code, not maintained for production.